Even with a customer-managed encryption key (CMEK) in effect, a Claude Enterprise member on a phone can enter a name into a search box and have it recorded in a log that the key doesn't protect. This might happen whenever a search carries its terms in the request URL, as lookups by name do on the web and in the apps. In the Claude mobile apps, one such lookup box is the search panel in the side menu.